After a round of dependency upgrades, a team lead at a field-service company finds that the video feature of their technician app works on Android and misbehaves on iPhones. She wants a first step before anyone digs through application code.

Her team uses the Zoom Video SDK in Flutter, where one app has a native setup on each platform. For platform-specific issues, the Flutter troubleshooting guide in the Zoom plugin for Claude, a partner-built plugin in Anthropic's knowledge-work-plugins repository, says two things. Confirm that the iOS/Android native setup and package versions match, and rebuild clean when plugin or native versions change.

Both apply to her case, because versions have just changed. She has the team compare the native setup and package versions for iOS and Android, correct any mismatch, and then do a clean rebuild before testing again.